**Q: I want to pull the structures for the research-grade references in Binder Gauntlet's developability panel. Which proteins and PDB entries do I need?**

A: The Binder Gauntlet back-tests page uses eight research proteins:

- DBL1_03 and DBL2_02, de novo PD-L1 binders: PDB 7XYQ and 7XAD
- Top7, a de novo fold that is not a binder: PDB 1QYS
- An anti-EGFR adnectin: PDB 3QWQ
- The anti-HER2 DARPin H10-2-G: PDB 4HRN
- An unselected consensus DARPin: PDB 2QYJ
- The anti-HER2 affibody ZHER2:342: PDB 3MZW
- An anti-CTLA-4 anticalin: PDB 3BX7

Each entry supplies both the sequence and the structure. Top7 and the consensus DARPin have no partner chain in their structures, while the other six are paired with their targets.